**Async tool output, result headers, and line prefixes in Inference hooks**

Async tools allow an application to answer a tool call immediately and deliver the tool's output after the conversation has moved on. An Inference hooks server (Claude Enterprise only) sees each of these as a `tool_result` block. The API can add short text for Claude, for example a header in a result or a prefix on each line of late output. Rules that depend on the start of a line, or that span lines, can miss such output, so match inside a line where possible.